A company that scripts workspace setup on Claude Platform has to tell the Admin API who the customer is, where their Enterprise Frontier Safeguards data is stored, and which customer key, if any, to attach. It authenticates with a credential able to attach storage, which differs from the credential used for onboarding calls. The customer's user profile ID goes in `user_profile_id`. The registered customer bucket goes in `safeguards_storage` and again in `transcripts_storage`. A registered key goes in `external_key_id`. Neither the customer nor an attached key can be removed from the workspace afterward.